**How many versions of the MCP connector header can I pick from, and is it one per request?**

There are three to choose from. The MCP connector, a beta that lets the Claude Messages API call remote Model Context Protocol servers without a separate client, is turned on with `mcp-client-2025-11-20`, `mcp-client-2026-09-15` or `mcp-client-2026-11-21`. Each name activates a different version of the connector, so a request should carry exactly one of them. Check that the platform you call accepts the one you choose. The combination to watch most closely involves the newest header: sending `mcp-client-2026-11-21` together with any other `mcp-client` header gets the request rejected with a 400 error. Beta headers for unrelated features can still travel alongside your single MCP header.